**About $0.018 versus about $0.12 on tau2-bench task 0**

Roughly $0.018 and roughly $0.12 are the two costs reported for task 0 of tau2-bench: the lower one for haiku-4-5 without thinking or effort knobs, the higher one for opus-4-7 with thinking set to adaptive and effort set to high. A cost falling between them while thinking/effort is set is said to show that the env vars never got to the call. Both figures and that reading come from `tau2-bench.md` in Anthropic's eval-audit-and-sweep skill, part of the "Picking the Right Model" workshop.